**Tracking `message_stop` with a flag in PHP**

`message_stop` is the stream event whose arrival a PHP program should confirm after streaming from the Claude API. When the server closes the connection in mid-stream, the PHP SDK ends the stream without raising anything, so the missing event is the sign of a cut-off response. Other drops surface as the HTTP client's own exception. With Guzzle 7, a connection reset raises PHP's `\RuntimeException`.

```php
$sawMessageStop = false;
try {
    // read events; set $sawMessageStop = true on message_stop
} catch (\RuntimeException $e) {
    // connection reset (Guzzle 7)
}
if (!$sawMessageStop) {
    // incomplete stream
}
```